Marco manages a museum's visitor services team. A contractor has proposed a tool that finds the right passages in the staff handbook, and Marco wants to understand the idea before approving it.

The technique is retrieval-augmented generation (RAG), which Anthropic's Claude Academy course "Building with the Claude API" reduces to three ideas. First, text is converted into numbers called embeddings. Second, those numbers are stored efficiently, in a vector database. Third, when someone asks a question, mathematical similarity is used to find the relevant content.

For the museum, each part of the handbook becomes an embedding and is stored with its text. A question such as "What do we do with lost property?" also becomes an embedding, and the system returns the handbook passages whose embeddings are most similar to it.